**Truncation, trimming and size caps count as edits**

Truncation is an edit under preserved thinking, the Claude API check that matches `thinking` blocks on models such as Claude Fable 5.1 and Claude Haiku 5.5 to the conversation behind them. So are client-side compaction, trimming old tool results at a later point, and dropping media because of a size cap. The API's own threshold compaction and context editing are exempt. They never register as edits because the comparison is made against the conversation in the form the client sent it.